**Q: How does riv2025-long-horizon-coding-agent-demo know a build is finished?**

The agent announces it with a fixed phrase. When the agent outputs "🎉 implementation complete", `claude_code.py`, the file that runs the agent's session loop, detects that text as the completion signal. The orchestrator, `bedrock_entrypoint.py`, then does three things with the GitHub issue that requested the build: it posts to the issue, marks it complete and closes it. This is the last step of the request lifecycle in the demo, an autonomous system that builds full-stack web applications from GitHub issues. Anthropic's repository was made for AWS re:Invent 2025 and is now archived.